On Monday morning, copper prices have moved and a mining company on Dele's watchlist has replaced its chief executive. Before touching his spreadsheet, he wants to be clear about what kind of change each one is.

The `model-update` skill in Anthropic's `anthropics/financial-services` repository opens with that question. Its first step, "Identify What Changed", determines the update trigger from five types:

- **Earnings release**: new quarterly actuals to plug in
- **Guidance change**: the company updated its forward outlook
- **Estimate revision**: the analyst is changing assumptions based on new data
- **Macro update**: interest rates, FX (foreign exchange) or commodity prices changed
- **Event-driven**: M&A (mergers and acquisitions), restructuring, a new product or a management change

Dele's copper move is a macro update, since it concerns a commodity price. The new chief executive is a management change and counts as event-driven.